**Q: I took my Claude API Terraform config, added `platform = "aws"`, and kept `organization_id` and `profile` since I thought the org ID was always mandatory. It's rejected. Why?**

The `organization_id` requirement applies on the Claude API. With `platform = "aws"` (Claude Platform on AWS) or `platform = "google_cloud"` (Claude Models on Google Cloud, Anthropic managed), the beta `anthropics/anthropic` provider refuses both `organization_id` and `profile`, so delete them from the block.

Two other things change on those platforms. The provider authenticates with the cloud's credentials in place of Claude API credentials, and fewer resources are available, so check the Terraform provider docs for the ones your configuration uses. On AWS the block also needs `aws_region`, `aws_account_id` and `workspace_id`; on Google Cloud it needs `google_cloud_project` and `workspace_id`.